A QA engineer at a travel company has seen two pieces of code each look fine alone and then fail where they meet. She wants both sides of every such joint compared, the project's checks run, and one clear answer at the end. The harness-verify skill in Harness Loop by Thinh Le, a plugin in the Claude plugin marketplace, is stage 5 of the Harness loop and does this. According to its listing, it cross-reads every seam from both sides and runs the project's own checks, ending in a single verdict. It has two points of use: after review, and per slice as slices land. She therefore applies harness-verify to each slice when it arrives, without waiting for the whole feature, and also uses it after the stage 4 skill, harness-review.